**Three advisor calls as a cost threshold**

Estimate how many times the executor model will ask for guidance during a conversation. A short task with one or two expected consults falls below the threshold, while a long agent run with at least three meets it. That count decides whether to switch on `caching` for Claude Platform's beta advisor tool, type `advisor_20260301`: the option is recommended only at three advisor calls or more.